`invalid_request_error`, with HTTP status 400, is what Claude Managed Agents returns when a domain list for `web_search` or `web_fetch` breaks the list rules. The check runs on agent create and agent update, and on session create and session update when the request supplies `tools`. The message identifies the list and the position of the bad entry, counting from zero:

```
allowed_domains.0: IP addresses are not supported...
```

Here the first entry of `allowed_domains` is an IP address.